**Q: Our contracts almost never say who the business owner is. I assume the claude-for-legal SaaS review puts in a best guess so the renewal record is complete?**

No, its instructions call for omitting the field. The saas-msa-review skill in Anthropic's claude-for-legal repository passes a renewal record to the renewal-tracker skill, and it tells Claude to leave out any field that cannot be determined from the contract or the context. Claude is also told to note which fields were missing so that a human can fill them in. The skill names three fields as especially likely to need human input: `clm_id`, `annual_value`, and `business_owner`. If neither the contract nor the context identifies the owner, `business_owner` is dropped from the record and reported as missing.